A hobbyist who maintains mods for a strategy game wants Claude to post each new release archive on two hosting sites, and both sites use a file picker. The agent runs on the browser toolset in the Anthropic Python and TypeScript SDKs, which is in beta.

Attaching a file is the job of the toolset's `file_upload` member, which starts switched off. Turn it on in `configs`, supply the `confirm` approval callable that it requires, and pass a file policy, the object that decides which paths may be uploaded. The shipped classes are `BetaLocalFilePolicy` for Python and `BetaNodeFilePolicy` for TypeScript. Point the policy at one upload directory holding only the release archives, not the whole project folder.

The policy checks paths where the SDK process runs, so it protects only a browser that shares that filesystem.